**Threat model: the ways in and out of a self-hosted agent sandbox**

A self-hosted environment in Claude Managed Agents moves tool execution onto your infrastructure. Your worker long-polls Anthropic's work queue, and Anthropic never dials in. Each path below has a named owner.

**Traffic leaving the container.** No egress restriction exists until you add one, so a shell command reaches whatever your VPC or firewall permits.

**Web requests made on the agent's behalf.** `web_search` and `web_fetch` execute on Anthropic's servers, beyond your firewall. Two controls apply to them. One is the agent toolset, through `enabled` and `allowed_domains` / `blocked_domains`. The other is the organization's web settings, found on the Capabilities page of the Console.

**A process misbehaving inside the container.** Anthropic cannot sandbox tool execution there, and it cannot verify your image or its supply chain. Harden the container (non-root user, read-only root filesystem, dropped capabilities) and give the tool process the least privilege it needs. For untrusted code, create a separate workspace and environment for each trust boundary.

**A stolen queue credential.** `ANTHROPIC_ENVIRONMENT_KEY` is created with the Console's "Generate environment key" action and covers one environment's work queue. Custody and rotation fall to you: hold it in a secrets manager and replace it upon exposure, since fast revocation is not something Anthropic can provide. On Claude Platform on AWS and Claude Models on Google Cloud (Anthropic managed), these Console keys do not work and the worker uses cloud credentials instead.

**Output that lingers.** Once tool output reaches your systems, Anthropic has no means of enforcing how long it is kept. Log retention and redaction are yours to define.